Connor does nearly everything from the keyboard. With many MCP servers connected to Claude Code and several workflow runs going, he got tired of tapping an arrow key row by row, and he needs a quick way to halt one run that has gone wrong.

Claude Code 2.1.281, from September 23, 2026, brought the `/workflows` and `/mcp` lists in line with other lists. Both gained paging with PgUp/PgDn and jumps with Home/End, and both accepted j/k and the mouse. Their arrow keys also began following rebinds of `select:previous` and `select:next`, so Connor's custom bindings for those actions carry over. To stop a run, he opens `/workflows`, moves the pointer to it and presses `x`. That release made `x` stop the run the pointer is on, so he checks the pointer's position first.